Why does the chat window of Anthropic's sample Claude support bot appear in Python alone? The reason is the framework: Streamlit, which draws that window, is a Python framework. A developer working in another language carries over the logic that sends messages to Claude and processes what the customer types. That logic sits in `chatbot.py`, or in the equivalent module of the target language, inside a class named `ChatBot`.